Opus 4.x advisors do not cover every Sonnet executor in the Claude API's advisor tool (beta), where the executor performs the task and the advisor guides it. `claude-opus-4-8` and `claude-opus-4-7` cannot advise Claude Sonnet 5.6 or Claude Sonnet 5.5. `claude-opus-4-6` cannot advise Claude Sonnet 5.6, Sonnet 5.5 or Sonnet 5. Some Sonnet models can guide these Opus versions instead: `claude-sonnet-5-6` and `claude-sonnet-5-5` are valid advisors for Claude Opus 4.8, Opus 4.7 and Opus 4.6 executors.